**Q: If I have a crawled copy of the Zoom Video SDK docs, it could be missing pages, so I should still check the official docs when I build. True?**

True. The Android Video SDK versioning reference in the partner-built Zoom plugin for Claude (GitHub repository anthropics/knowledge-work-plugins) gives this caution: "Crawl of docs subpages may miss dynamic pages; confirm against official docs at build time." A crawl is an automated collection of pages, and the stated risk is that dynamic pages may not be captured in it. The reference says "may miss", so it presents the gap as a possibility. Its advice is to confirm details against the official docs at the time you build your Android integration.